Two teams at an advertising agency automate Claude in Slack, each with its own key. The reporting team's light dashboard started getting `429` responses on the same afternoon that the operations team ran a heavy export, and nobody could see how the two were connected.

In the Claude Tag API (beta, Claude Enterprise organizations only), rate limits belong to the organization and not to the key. There is one budget for reads (every `GET`: a burst of 120, then 2 per second) and one for changes (every `POST` and `DELETE`: a burst of 60, then 1 per second). All keys share both, so the export drained the reads that the dashboard needed.

The teams should schedule or throttle their jobs against the shared totals. Their other Admin API calls fall under separate limits and don't count against these two budgets.